**I'm sketching out types for a small client and I'm curious: when I retrieve an agent through the Bedrock flavor of Managed Agents, what kind of object comes back?**

You get a `BetaManagedAgentsBedrockAgent` object. That is the return type of the Get Agent (Amazon Bedrock) endpoint in the Claude API beta, `GET /anthropic/v1/agents/{agent_id}`, and it represents a Managed Agents `agent` on Amazon Bedrock.

In the example 200 response, the object is JSON whose `type` field has the value `"agent"`. It carries general details such as `id`, `name` and `version`, along with values that refer to AWS, such as an `execution_identity` of type `aws_role` and an MCP server entry of type `aws_agentcore_gateway`.